Every developer at Bruno's firm loses Claude Code at the same time, and his relay server's log shows `401` coming back from upstream. He also dreads the next round of emailing fresh keys to sixty people.

This symptom appears when credentials behind an LLM gateway expire or need rotation. Bruno rotates the provider credential, which the gateway uses to forward requests, on its own schedule. Developer keys rotate at the gateway, and an `apiKeyHelper` handles per-developer rotation without redistributing settings. It is a command in the managed settings file that authenticates to the secrets store as the local developer:

```json
{
  "env": {
    "ANTHROPIC_BASE_URL": "https://llm-gateway.example.com"
  },
  "apiKeyHelper": "/usr/local/bin/get-gateway-key"
}
```

Bruno leaves `forceLoginMethod`, `forceLoginOrgUUID`, and `forceLoginGatewayUrl` out of that file; the first two block `apiKeyHelper` at startup. Server-managed settings, if used, can take precedence and stop the helper from applying.